An invoicing service for freelancers has years of password accounts. A customer adds its connector in Claude and clicks **Continue with Claude**, and the email address in the ID token matches one of those old accounts. The developer's first draft merges the two silently.

In sign-up from a connector, part of the beta for signing in with Claude, a matching email address can require the person to log in to that existing account first. When it does, the authorization server keeps Claude's request (the saved authorization request that asks for access to the person's account) and asks for a new login.

The result of that login decides the linking. If the customer logs in to the matching account, the server links it and continues at the permission screen, where the customer allows Claude access. If the customer logs in to some other account, the server doesn't link it.